**Q: So I can unit test a Claude Code hook script just by feeding it fake JSON and looking at the exit code, right?**

Yes, that is the method shown in the advanced reference of the hook-development skill in the plugin-dev plugin (`anthropics/claude-plugins-official`). Its example `test-hook.sh` pipes sample JSON into a script called `validate-bash.sh` and checks `$?`, the shell variable holding the last exit code. The safe command `ls` should produce exit 0, meaning approve. The dangerous command `rm -rf /` should produce exit 2, meaning block. Each test prints a passed or failed line.

```bash
# Test 1: Approve safe command
result=$(echo '{"tool_input": {"command": "ls"}}' | bash validate-bash.sh)
if [ $? -eq 0 ]; then
  echo "✓ Test 1 passed"
else
  echo "✗ Test 1 failed"
fi

# Test 2: Block dangerous command
result=$(echo '{"tool_input": {"command": "rm -rf /"}}' | bash validate-bash.sh)
if [ $? -eq 2 ]; then
  echo "✓ Test 2 passed"
else
  echo "✗ Test 2 failed"
fi
```